An SDK contributor thinks that the Model Context Protocol (MCP) project needs an extra step in the path by which people advance from newcomer to maintainer. She also wants to propose a project policy that doesn't exist yet, and she needs to know how each idea gets approved.

Both go through the MCP Governance Working Group. A new governance policy needs working group consensus to sponsor it, then a Process SEP (a proposal that changes a governance process), then a Core Maintainer vote. Substantive revisions to governance docs other than the Governance document itself follow that same three-step route.

Her other idea is a structural change to the contributor ladder, the tiers through which contributors advance. It requires the same consensus, Process SEP and Core Maintainer vote, plus a community comment period.